Some schema edits to the SQLite database of the anthropics/healthcare documents server cost users nothing, while others make everyone delete their database. Editing a view or trigger is the free kind, because both get dropped and recreated each time the database is opened. Removing a column is the breaking kind, and it requires a bump to `SCHEMA_VERSION`. After either sort of change, the check prescribed by the contracts `verify` skill is to open the real database in read-only mode and see that `PRAGMA user_version` has stayed where it was.